**Getting the summary written before the user needs it**

"Compaction on the Claude API kicks in at a token threshold. Can I avoid making a user sit through it?"

The summary that compaction puts in place of older turns is generated by the model, and generating it takes time, so the question is which request does the waiting. With a token threshold, the request that crosses it writes the summary first, and that user's turn is delayed. If an on-demand form of compaction is offered for your setup, send a separate request in the background while the conversation still has room. That request returns the summary, and no user turn waits for it. Either way, compaction changes what the model sees, so check recall on your eval.